To keep problems in a modified program from being wrongly blamed on the authors of earlier versions, modified versions have to be marked as changed. For the protection of developers and authors, the software comes with no warranty. Users' rights rest on a two-step method in which developers first assert copyright and then offer a license to copy, distribute and/or modify. All three points are made in the preamble of the GNU General Public License version 3, dated 29 June 2007.